**Change request template: decommissioning an MCP tunnel in Claude Enterprise**

*Reason for the change.* An unused MCP tunnel does not clean up after itself. Its tunnel stack runs, and its tokens and certificate authority (CA) sit on the cluster or host, until the tunnel is removed.

*Rollback.* None is available, because removal is permanent.

*Checks before approval.*

1. Does anyone suspect a compromise? If so, reject this request and follow the procedure for responding to a compromised MCP tunnel.
2. Will another cluster or host keep serving the tunnel? If so, reject this request and remove only the one cluster or host.
3. Is this a research preview tunnel? Open its page in claude.ai. A **Beta** badge, a **Beta token**, or a missing **Connect tokens** section marks it as one, and "Upgrading from research preview" has to be read first.

*People needed.* An Owner, meaning a person with the Owner or Primary Owner role, works in claude.ai. An engineer runs the commands on every install of the stack, so list all installs in the request.

*Plan.* Each step is complete before the next one starts.

| Order | Step | Done by |
| --- | --- | --- |
| 1 | Remove the connectors | Owner |
| 2 | Stop the tunnel stack | Engineer |
| 3 | Archive the tunnel | Owner |
| 4 | Delete the stored credentials | Engineer |

*First action.* The Owner opens **Organization settings > Connectors** in claude.ai and removes each custom connector that points at the tunnel domain. The engineer leaves the stack running until the Owner confirms that this is finished.